**I'm new to Claude. How do I link my Google Drive, and how will I know it worked?**

The Google Drive connector takes three steps to set up:

1. Go to the Connectors directory in claude.ai, at claude.ai/customize/connectors.
2. Find **Google Drive** and select it to open its page, then select **Connect**, **Connect to Claude**, or **Add**, whichever the page shows.
3. Sign in to your Google account and grant the requested permissions.

To confirm, check your connectors list at claude.ai/customize/connectors/yours once you're back in Claude. Google Drive should be there with no **Connect** button. On Team and Enterprise plans, Google Drive won't appear in your connector list until an Owner has added it for your organization.